**Jeff Reihl on Claude on Amazon Bedrock for legal work**

Jeff Reihl, an Executive VP and CTO quoted on Anthropic's "Claude on AWS" page, explained why his company chose Claude on Amazon Bedrock as an important part of its AI strategy. He named three requirements of legal use cases: high-quality technical analysis, long context windows for processing detailed documents, and fast outputs. Claude on Amazon Bedrock is the API option in which AWS fully manages the Claude models.